Filing a W-4, attaching a certificate to an employee and uploading a signed form to Paycor have one thing in common: each puts a document into the user's Paycor records. When a user asks Claude for that kind of task, the Paycor WISE Assistant plugin, which brings Paycor's AI-powered assistant into Claude, has a skill intended for it, named `upload-to-wise`.